**I keep hearing about advertising inside ChatGPT. Is there anything in AdWhispr Ads & Marketing Agent for that?**

There is: the plugin includes an item named `chatgpt-ads`. The Claude marketplace listing for AdWhispr Ads & Marketing Agent says that it launches and manages ChatGPT ads, also called OpenAI Ads, from chat. The listing describes the format as chat-card ads with context-hint targeting inside ChatGPT. It is meant for cases such as when a user wants to advertise on ChatGPT or run OpenAI ads.